An engineer building software for accountants must pick a language model, and her users' spreadsheets are huge. She would like to see what a company with similar demands required and how it decided.

Anthropic's case study on Crunched, an AI Excel analyst for finance and consulting power users, records both. Crunched needed an AI foundation that could handle workbooks with 50+ tabs and thousands of formulas. It also had to stay accurate on finance-specific calculations such as DCF (discounted cash flow) and LBO (leveraged buyout) modeling. Crunched evaluated multiple LLMs and chose Claude for three reasons in combination: speed, accuracy on quantitative tasks, and reliable performance on complex, multi-step financial modeling workflows. The models that the case study names in Crunched's results are Claude Sonnet 4.5 and Claude Opus 4.5.